Subtitles for short clips are translated on demand at a small video-localization company, while back catalogs go out in bulk. The first path uses the Messages API and the second uses the Message Batches API, both through the Anthropic SDK. The operations lead only wants to see those requests and the tokens that they consume, and he worries about picking the wrong setup.

For this need, no choice is wrong. Claude Platform offers OpenTelemetry tracing from the SDK (SDK tracing), from the Claude API (API tracing), or from both together, and all three options record Messages API requests, Message Batches API requests, and token usage. The decision can rest on other differences. SDK tracing is configured in code and needs no permission, while API tracing requires the Admin permission and adds details such as each model run within a request.